**I'm new to this. I want Claude Fable 5.2 to drive the browser on my own machine, and my company buys Claude through Bedrock. Will the SDK's helper classes work?**

You shouldn't count on them. The Claude SDKs include classes that connect browser use or computer use to your own browser or desktop, but Anthropic's docs don't list Claude Fable 5.2 on Amazon Bedrock for those classes. Moving to Claude Mythos 5.2 wouldn't help, since that model on Bedrock is unlisted as well.

The gap covers both cases: hooking up a browser and hooking up a desktop. Both models reach Bedrock only through the `bedrock-runtime` endpoint, so check that endpoint's documented limitations before you commit to this design.